**Rotation announcements for the transparency log signing key**

The published key fingerprints are where Anthropic announces a planned signing key rotation for the Access Transparency transparency log (beta), at least 30 days ahead. The announcement gives the switch date, what changes on that date, and when to upgrade the `axt-verify` verifier. After the switch, verify one checkpoint signed by the new key and a consistency proof leading to it from your saved checkpoint. A checkpoint commits to the whole history, so those two checks also cover every earlier entry.